# Letting Claude Code test a page in your browser

Owen maintains a booking site. After every change he opens the signup form, fills it in by hand, and copies console errors back into Claude Code.

The `/claude-in-chrome [task]` skill removes that loop. It is a skill bundled with Claude Code that has Claude carry out a task in his browser through Claude in Chrome, such as testing a page, filling a form, or reading console logs. The skill is available when Chrome integration is enabled for the session, or when Claude Code can offer to install the extension. One way to enable the integration is at launch:

```
claude --chrome
```

Inside the session, he describes the task:

```
/claude-in-chrome fill in the signup form and read the console logs
```

The similarly named `/chrome` command has a different job: it configures Claude in Chrome settings.